**nvflare-convert-huggingface**

`nvflare-convert-huggingface` is one of the conversion skills in the NVIDIA FLARE plugin in the Claude marketplace. Its input is existing training code written with the Hugging Face Transformers `Trainer` or the TRL `SFTTrainer`, and its output is an NVFLARE (NVIDIA FLARE) federated job. The conversion uses local validation, job export, and this call:

```python
flare.patch(trainer)
```